**What comes back after archiving a Workspace through the Claude API?**

*I assumed an archive call would give me an empty response, like many delete-style endpoints do. Is there anything to parse?*

There is. When `POST /v1/organizations/workspaces/{workspace_id}/archive` succeeds, the Claude API answers with HTTP 200 and a Workspace object in the body. The object identifies itself with `"type": "workspace"`, and in the example response its `archived_at` field carries a timestamp. An excerpt of that example:

```json
{
  "id": "wrkspc_01AbCdEfGhJkLmNpQrStUvWx",
  "archived_at": "2024-11-01T23:59:27.427722Z",
  "type": "workspace"
}
```

So your client should parse JSON from a 200 response to the Archive Workspace endpoint instead of expecting an empty body.